A protein engineer who wants to design de novo miniprotein binders from Claude Code, on a GPU machine under their own control, needs roughly five minutes for installation and model selection. They add the marketplace with `/plugin marketplace add anthropics/life-sciences`, install the skill with `/plugin install binder-gauntlet@life-sciences`, check with `/status` that the right organisation is active, and choose the model with `/model <program model id>`. These commands make up step 1 of Route A in the guide to Binder Gauntlet, a skill published in Anthropic's life sciences marketplace.